Consecutive `user` messages are merged by the Claude Messages API. This matters for async tools: if one `user` message contains text or an image and the next contains a late result (a follow-up `tool_result` for an already answered call), the merged content has the text or image first. A request split this way therefore fails just as a single badly ordered message does, with the 400 error `` `tool_result` blocks must come before other content ``.